Quality of Korean legal documentation, together with technical capabilities, decided which AI model would power the South Korean legal assistant SuperLawyer. Several models were evaluated, and Law&Company chose Claude. "Claude demonstrates exceptional capabilities in generating Korean legal documents," said Bon-hwan Kim, the company's CEO, in Anthropic's case study. In Kim's view, an understanding of legal matters paired with extensive training in Korean is what let Claude outperform other models at high-quality legal writing.